`06_memory.py` is the sixth program in the building-blocks code-along of Anthropic's cwc-workshops repository. It demonstrates the memory tool, a client-side tool through which Claude asks to `view` and `create` files under `/memories` while the developer's code decides where they land. It also turns on context editing, which drops old tool results server-side once a conversation gets long. On every run, the script wipes and recreates its `./sutro_memories/` directory, and the README states that this is on purpose.

```bash
python 06_memory.py
```